**Briefing: the Nakama fleet at Anthropic Japan**

**Subject.** On October 16, 2026, Shahboz Ibragimov, a business development representative on Anthropic's Japan team, published an account of the agents that prepare his sales work. He calls them the Nakama, and they run on Claude Managed Agents, which was in beta.

**Reported result.** By his estimate, the fleet saved him around 60 hours of work. He reached the figure by looking at the weekly log of what the agents got through and counting each task as the time it would have taken him manually. The freed time, he said, went to work that agents cannot yet do effectively: conversations with customers, outbound strategy, cross-functional projects and helping teammates build their own fleets.

**Models.** The lead-routing agent Furiwake and the Salesforce-updating agent Shoudan ran on Sonnet, the smaller model, since both follow a written rulebook. Sabaki (lead triage), Nokori (meeting summaries and follow-ups) and the coordinator ran on Opus, the larger model, because their work takes more judgment. He singled out the coordinator as needing Opus most: it edits the other agents' instructions, so a single bad edit would reach every agent.

**Access.** Credentials for his email and for Salesforce are kept in Managed Agents vaults. He wanted that access under control because it covers customer conversations and company records.

**Slack.** The fleet works alongside Claude Tag, which is Claude set up as a member of the Slack workspace. A person or an agent in any channel that Claude has joined can tag @Claude with a request, which Claude then handles in the thread. Ibragimov's view was that, after configuration, users have nothing new to learn, because tagging Claude works like tagging a colleague.